Priya is building a warehouse assistant on the Claude Agent SDK. She created an MCP (Model Context Protocol) server in her SDK code, with a tool called `lookup_part`. In her logs the tool shows up as `mcp__inventory__lookup_part`, so she wrote a small function that strips the front off every name before matching it.

She can delete that function. Tool names from SDK-created MCP servers carry an `mcp__<server>__` prefix, and the Claude Code environment variable `CLAUDE_AGENT_SDK_MCP_NO_PREFIX` skips it when set to `1`:

```bash
export CLAUDE_AGENT_SDK_MCP_NO_PREFIX=1
```

With the variable set, her tools use their original names, so `lookup_part` stays `lookup_part`. The variable is for SDK usage only, and it concerns tools from MCP servers that the SDK creates.